A team lead named Amara notices that her developers keep stopping their work to write progress summaries for colleagues. She wonders whether the Claude Code sessions they already run could do some of that reporting.

Anthropic presents artifacts, announced for Claude Code on June 18, 2026, as an answer to this problem. An artifact is a live, shareable web page that captures a session's work in progress and updates as the session continues. According to Anthropic, "Artifacts make it easier to collaborate on shared work, so teams can spend more time building and less time communicating status updates." In practice, one of Amara's developers would ask the session for an artifact and share it from the page header. Teammates would then see each update the moment it is published, at the same link.